**I rely on Terraform to revert manual changes. Does that hold in both directions for a federation rule's workspaces?**

Just one direction is reverted. Suppose someone disables the rule in a workspace that an `anthropic_federation_rule_workspace` names. The next `terraform plan` from the Anthropic Terraform provider shows the change, and the next `terraform apply` enables the rule there again.

Now suppose someone enables the rule in another workspace. Terraform does nothing, the rule stays enabled in that workspace, and a plain `terraform plan` reports no changes. Use `terraform plan -refresh-only` to see the addition in `workspace_ids`.

While `applies_to_all_workspaces` is `true`, both changes only edit that list, since the rule is enabled everywhere.